"Private project" is the label that Claude Enterprise's Spend by tag page shows in place of a private project's name, and the page's CSV export uses the same label. For classic projects the masking stops there: the Analytics dashboard, the Analytics API, and the Compliance API still show the real names. Projects on the new version of projects (beta) appear as "Private project" in Spend by tag unless everyone in the organization can open them.